**`claude-haiku-5-5`, `claude-fable-5-2` and `claude-mythos-5-2` in the Anthropic Ruby SDK**

`claude-haiku-5-5` was added to the Anthropic Ruby SDK in version 1.77.0, released on 2026-10-07. That version also added typed tool calls for the computer and browser toolsets. Two further models, `claude-fable-5-2` and `claude-mythos-5-2`, were added together about a month later in version 2.7.0, which came out on 2026-11-09.